A customer-managed encryption key (CMEK) is a key that you create in your own key service, such as AWS KMS, and that Anthropic uses to protect your Claude data. Should that key be deleted, Anthropic has no way to recover the data it protects. This holds for a key attached to a Claude Platform workspace and for a key added to a Claude Enterprise organization.